A junior banker has built all the detailed tabs of a deal workbook and now faces the blank first page that senior readers will see. He is unsure what belongs on it and how much to write. Step 6.1 of the datapack-builder skill, in the investment-banking plugin of Anthropic's financial-services GitHub repository, specifies the contents of a data pack's executive summary, which should be concise and fit on one page.

It includes a company overview of 2-3 sentences covering business model, products or services, and geography. Key financial metrics appear in table format: revenue, EBITDA (earnings before interest, taxes, depreciation and amortization) and growth rates. The summary also lists 3-5 investment highlights, which are key strengths or opportunities, mentions notable risks or considerations briefly, and adds transaction context if applicable.